**Publishing an approved MCP catalog for Claude Code**

Claude Code's "approved catalog" pattern lets users add MCP servers from an approved list, but Claude Code has no built-in MCP server registry for browsing and installing them. Administrators publish the list themselves. One way is to share it, along with its `claude mcp add` commands, somewhere users will find it, such as an internal wiki. Another is to distribute the servers as plugins through a managed plugin marketplace, which users browse and install from with `/plugin`.